**One legacy gateway, seven languages**

*Every team here goes through a gateway that only understands `X-Api-Key`, and it's frozen. Is there one recipe for all the Anthropic SDKs once we're on API version `2026-10-21`?*

There are two recipes, split by language. On that version the SDKs send the key to the Claude API as `Authorization: Bearer <key>`, so each client has to put it in `X-Api-Key` another way.

The first recipe intercepts the outgoing request and moves the key out of `Authorization`:
- Python uses an `auth` function on the HTTP client.
- PHP and Ruby use a middleware.

The second recipe sets the `X-Api-Key` header by hand:
- TypeScript uses `defaultHeaders`.
- C# uses `ExtraHeaders`.
- Go uses `option.WithHeader`.
- Java uses `putHeader`.

PHP has a trap: the client's `extraHeaders` must not be used here, because a request's own `extraHeaders` replace them.